**`retry-after` on Claude Platform OAuth back-end calls**

`retry-after` sets the minimum wait when the token or pushed authorization request (PAR) endpoint of Claude Platform OAuth (beta) answers `429` or `5xx` without a string `error`. Back off, and if the header is present, wait at least that long. Issue each retry from code you wrote, since the automatic retries of an HTTP client might not run for this kind of response. Two cases come first and don't follow this rule: `501` is never retried, and a failed refresh has its own handling.